**Building a full URL for a Zoom Video SDK call**

To turn a path from the Zoom plugin's Video SDK inventory into a complete request address, two pieces are joined. The second piece is the endpoint path, and all the paths that `video-sdk-api.md` lists share the prefix `/videosdk/`. The first piece is the base URL of the Zoom Video SDK REST API, `https://api.zoom.us/v2`. Listing sessions, for instance, combines them like this:

```
GET https://api.zoom.us/v2/videosdk/sessions
```